Some MCP servers introspect the tokens they receive. When such a server sits behind a Keycloak realm for self-hosted Claude Managed Agents grants, the deployment's client alone is not enough. The administrator adds another client, switching off **Standard Token Exchange** and switching on **Client authentication**. This introspection client is then named in **Included Client Audience** on an additional **Audience** mapper, one in each client scope that represents an MCP server scope.